`notion` is one of the document format preferences in Anthropic's Small Business plugin. With it set, a document such as a proposal is created as a page through the Notion connector, in a destination that the owner names, and an existing page is never overwritten. The write rules are the ones `shared/artifact-style.md` sets for this preference. If Notion is not connected for a given run, the plugin's document format file tells Claude to say so and fall back to the HTML artifact, without blocking the deliverable.